**Q: I was planning to grab the media stream first and then join the Zoom Video SDK session from my Vue component. Is that order fine?**

Reverse it. The Zoom plugin for Claude (anthropics/knowledge-work-plugins) says to call `getMediaStream()` only after `join()`. Its Vue 3 example awaits `join` with the topic, signature and user name, which the component receives as props. Then it gets the stream with `getMediaStream()`, sets the `isJoined` ref to true, and refreshes the participants list through `updateParticipants()`, a helper that calls `getAllUser()` on the client.

```typescript
const joinSession = async () => {
  if (!client.value) return;

  await client.value.join(props.topic, props.signature, props.userName);
  stream.value = client.value.getMediaStream();
  isJoined.value = true;
  updateParticipants();
};
```